**Parallel work and dependent work in an agent team**

A case-study picker cannot score relevance until it has the prospect's priorities, whereas a pricing modeler needs only the rules file, seat count and usage tier. That difference shapes the Claude Cookbook's sales-proposal example (May 3, 2026) for Claude Managed Agents (beta): its coordinator, on `claude-opus-5` by default, launches `prospect_researcher` and `pricing_modeler` together and holds `case_study_picker` until the research returns. The inputs for each subagent, the moment to ask the advisor (a model it consults mid-turn), and the destination `/mnt/session/outputs/proposal.md` are all written as numbered steps in the coordinator's `system` prompt.